A cardiologist at Banner Health hears that oncology colleagues get AI help with chart preparation and asks whether other departments, clinical or not, were meant to be next.

When Anthropic's case study was written, Banner was expanding the chart preparation capabilities of BannerWise, its Claude-powered AI platform, to specialties including neurology, cardiology and infectious disease, with plans to reach all other specialties in the coming years. The team was also developing an automation agent using Anthropic technology to streamline the workflow, described as critical for broader adoption. Outside the clinic, Banner was exploring Claude Code for its software development practices. Future applications were planned for customer experience centers, revenue cycle operations and supply chain management. These were efforts under way or intended, not finished results.